After a CA certificate is registered with `POST /v1/tunnels/{tunnel_id}/certificates` (Create Tunnel Certificate), the Claude API answers with an object describing the certificate now attached to the tunnel. Seven fields appear in it: `id`, `tunnel_id`, `fingerprint`, the timestamps `created_at`, `expires_at` and `archived_at`, and `type` with the fixed value `"tunnel_certificate"`. The Tunnels API, which is in research preview, calls this object `BetaTunnelCertificate`.